# Briefing: the Lovable connector in the Claude marketplace

**What it is.** Lovable has a listing in the Claude marketplace with an "Add to Claude" option and the one-line description "Build, iterate, inspect, and deploy Lovable apps". The connector is the Lovable MCP Server. According to its listing, the server lets a user create Lovable projects, iterate on them, inspect them and deploy them. It offers 24 tools, each identified by a name such as `get_me` or `deploy_project`. This briefing covers three groups of those tools.

**Account and workspaces.** Three tools concern the user and the workspaces:

- `get_me`
- `list_workspaces`
- `get_workspace`

The two workspace tools form a pair, with a plural `list_` name and a singular `get_` name.

**Projects.** The same pairing appears in `list_projects` and `get_project`. Three further tools are named for an action on a project: `create_project`, `deploy_project` and `remix_project`. Creating and deploying are two of the four activities in the server's description, and each has a tool of matching name. Two more listing tools are named for particular kinds of project, `list_template_projects` for templates and `list_library_projects` for library projects.

**Database.** The server has two database tools. One is `get_database_status`, named for retrieving a status, and the other is `enable_database`, named for turning a database on.

These three groups account for 12 of the 24 tools: three for account and workspaces, seven for projects and two for the database.